**Q: I've always taught struggling kids to hunt for clue words in word problems. I assume the lesson differentiation skill in Claude for Teachers will put those tips on my below-level worksheet?**

Its instructions forbid that. Rule R4 in the math reference of Anthropic's k12-lesson-differentiation skill reads: "Scaffolds support thinking without revealing answers. NEVER answer-revealing hints. NEVER keyword strategies." The example it gives of a banned keyword strategy is "Look for 'together' — that means combining". The reason stated is that such strategies undermine standards that test against shortcuts. A below-level scaffold, meaning a support added for students working below grade level, has to help the student reason about the problem, and the reference rules out any hint that gives the answer away.